In a Claude API turn where every call goes to a tool that Anthropic runs, such as `web_fetch`, execution has normally finished by the time the response arrives. Anthropic's server-side loop has already performed the operation and passed its output to Claude. The application takes no part in that loop: it turns the tool on and reads the answer. The record of what ran and what was returned appears in the response as `server_tool_use` blocks.